Sonnet 4.6 and Sonnet 4.5 have neighboring version numbers and different outcomes. Claude Sonnet 4.6, a previous-generation Sonnet, resolves directly to the Claude API model ID `claude-sonnet-4-6`. Claude Sonnet 4.5 is retired on Anthropic-operated platforms, and `claude-sonnet-5-6` (Claude Sonnet 5.6) is its suggested replacement. Amazon Bedrock's `bedrock-runtime` is an exception that still serves Sonnet 4.5.